A crawl of Zoom Meeting SDK material for Android captured 1003 pages of API reference and 70 pages of docs, so the API reference makes up by far the larger share. These two counts form the crawl coverage snapshot recorded in the Android Reference Map. The map belongs to the Zoom plugin, a partner-built Claude plugin for planning, building and debugging Zoom integrations that lives in the anthropics/knowledge-work-plugins repository on GitHub.